Cloud Peering Provider Exchange is a tag, or operation group, of the Zoom Number Management API, and it handles peering phone numbers. The Zoom plugin for Claude lists five operations in it. Four share one path and list, add, update or remove peering numbers, and the fifth lists peering phone numbers for a provider. Operation IDs appear beside each endpoint:

```
GET    /number_management/peering_numbers          listPeeringPhoneNumbers
POST   /number_management/peering_numbers          addPeeringPhoneNumbers
PATCH  /number_management/peering_numbers          updatePeeringPhoneNumbers
DELETE /number_management/peering_numbers          deletePeeringPhoneNumbers
GET    /number_management/carrier/peering_numbers  Listpeeringphonenumbersforprovider
```